The monthly API credit pool on a Claude Team plan gathers the Claude API credits for all seats into one monthly balance. Its size is calculated from the seats on the plan, and it is capped at $500. Adding seats can raise the pooled balance for the next cycle, but the monthly amount does not go above that cap.